Three topics make up the scope of "Set up your organization", the Enterprise Frontier Safeguards (EFS) guide for companies that serve Claude to their own customers: terms, bucket, and workspaces. EFS is in beta and is available under a company's agreement with Anthropic. A company that has no customers using Claude through it belongs in a different guide, "Set up Enterprise Frontier Safeguards on Claude Platform". When customer traffic runs on another platform, "EFS availability" is the place to begin.